**How to roll out group-based access on a Claude Enterprise plan**

On a Claude Enterprise plan, a member's access can come entirely from groups and custom roles. A custom role is a set of permissions that an admin defines, and a group is a collection of members that can carry those roles. The recommended sequence has six steps:

1. Build the custom roles, with the permissions each should grant, in Organization settings > Roles.
2. Set up groups in Organization settings > Groups, or sync them from your identity provider.
3. Attach the custom roles to the groups.
4. Place members in the right groups.
5. Change each member's organization role to Custom.
6. Turn on, at the organization level, the features you intend to control per group.

Once these are done, what a member can do depends on which groups they belong to and which custom roles those groups hold.

The last step has to wait until steps 1 through 5 are finished. If a feature is switched on for the organization while members still hold their earlier roles, some of them could reach it through that earlier role for a brief window.

Step 4 matters before step 5 for a related reason. A member on the Custom role who belongs to no group, or whose groups have no custom roles attached, has no permissions. That person can't open any product and arrives at their settings page after signing in.

New hires can skip the role change. Owners, Primary Owners, and custom roles whose User Management permission is "Can manage" can pick "Custom" in the invitation itself, and the newcomer's access then follows their group memberships once they join.